Colleagues are more convinced by a Claude Code example taken from their own codebase than by any outside documentation, since it shows the tool working on a problem they also face. An engineer can use this by dropping a prompt, a screenshot or a small win into a pull-request description, a standup thread or an engineering channel, wherever teammates are already reading. The Claude Code champion kit, a guide for engineers driving adoption, names this behavior "share what you discover".